**User profile support on `bedrock-mantle` and `bedrock-runtime`**

`bedrock-mantle` (Claude in Amazon Bedrock) and `bedrock-runtime` (Claude on Amazon Bedrock) both support user profiles, which attribute requests to end customers. On `bedrock-runtime`, user profiles work with the Messages API, `InvokeModel`, and `Converse`, including streaming. Batch inference jobs and requests for Claude Opus 4.1 are exceptions on Amazon Bedrock, and they should not carry a user profile ID.